**Measuring how high the right result appears**

Finding the correct chunk is one question for a retrieval augmented generation (RAG) system, and placing it near the top of the list is another. The Claude Cookbook's RAG guide evaluates placement by imagining someone reading results from the first one downward and asking how soon they reach what they need. The resulting score lies between 0 and 1, reaching 1 when a correct result leads the list for every query. That ranking metric is Mean Reciprocal Rank @k, abbreviated MRR.